**`modelPricing` outranks the Claude Desktop pricing keys**

`modelPricing`, when present in Claude Code's managed settings, takes priority over all three pricing keys of Claude Desktop on 3P (third-party). Those keys, each available since version 1.37937.0, are `inferenceModelPricingEnabled`, which shows an estimated cost on the Usage page, `inferenceModelPricingMultiplier`, which scales that estimate, and `inferenceModelPricing`, which supplies per-model rates. An administrator who configures any of them should know whether Claude Code's managed settings already contain `modelPricing`.